Jobs, account details and reference material have their own tools in one B2B lead plugin for Claude. The job tools include `enrichley_list_jobs`, `enrichley_get_job_status` and `enrichley_get_job_metadata`. On the account side there are `enrichley_get_account_status` and `enrichley_get_business_context`. Reference tools include `enrichley_get_result_schema`, `enrichley_get_download_instructions` and `enrichley_get_usage_guide`. As the shared prefix in each name shows, they are all part of the Enrichley plugin, which is listed on the Claude marketplace.